`session_id` and `cwd` are common fields in the JSON that Claude Code passes to a hook's stdin on every event. Hooks are user-defined commands that Claude Code runs at lifecycle points. `session_id` is a unique ID for the session, and `cwd` is the working directory when the event fired. Each event type then adds its own data. A `UserPromptSubmit` hook gets the `prompt` text, while a `SessionStart` hook gets a `source` whose value is `startup`, `resume`, `clear`, `compact`, or `fork`.